"Startup Builds: Getting Started with Loops" is an Anthropic webinar that teaches how to build a loop in Claude Code that finishes. The method it presents has three parts: define what done means, set a budget, and add a checkpoint. Mark Nowicki of Anthropic's Applied AI team leads the session, which is described as building a working loop live.